**Saving two EFS regions with no key of our own: what does the call look like?**

*Chatty version: we made US and global buckets with Terraform, decided against a key, and now I'm staring at the Python SDK.*

List both regions under `storage` and omit `cmek`, the customer-managed encryption key argument:

```python
client = anthropic.Anthropic()

controls = client.beta.organization.providers.google.projects.data_controls.update(
    "123456789012",
    storage={
        "type": "enabled",
        "buckets": {
            "us": {
                "project_number": "BUCKET_PROJECT_NUMBER",
                "bucket_name": "YOUR_BUCKET_US",
            },
            "global": {
                "project_number": "BUCKET_PROJECT_NUMBER",
                "bucket_name": "YOUR_BUCKET_GLOBAL",
            },
        },
    },
)
```

The first argument is the number of the Google Cloud project that calls Claude. Each bucket's name and project number come from Terraform's output. A platform with its own key for Enterprise Frontier Safeguards (EFS, beta) adds `cmek={"type": "enabled", "external_key_ids": {"us": "ekey_..."}}`. The call needs an admin access token.